# Design note: handling results in an RBAC Group rename tool (Claude API)

**Scope.** Our internal admin tool lets staff rename role-based access control (RBAC) groups. It wraps one Claude API call, Update RBAC Group, sent as `POST /v1/organizations/rbac_groups/{rbac_group_id}`. That call updates a group's name, and we can use it because we are a Claude Enterprise organization, which the RBAC Groups API requires.

**Which groups get a rename button.** The endpoint cannot modify groups that an identity provider provisioned. The tool therefore hides the button when a group's source type is `"scim"`.

**Success path.** The call returns an `RBACGroup` object. The tool refreshes its row from the fields that the example 200 response shows:

- `id`, for example `rbac_group_012rppKaSVsmTo6NqRDXQXNF`, is the row key.
- `name` is the label on screen.
- `role_ids` lists role IDs such as `rbac_role_016J8xVtKpDq3Wy9ZmN2hR4s`.
- `source_type`, which is `"direct"` in the example, drives the button rule above.
- `type` has the value `"rbac_group"`.
- `created_at` and `updated_at` are timestamps such as `2024-10-30T23:58:27.427722Z`.

Rows are keyed on `id` because the API lets several groups share a name.

**Failure path.** The handler has two branches. It first reads `error.details.error_code` from the response body and matches `sandbox_egress_restricted`, the code that this endpoint can return with HTTP status 403. Everything else goes to the shared handler for the Claude API's general HTTP errors, since Update RBAC Group can return those as well.